A consulting group already uses its decrypting web gateway to control which Claude organizations are reachable from its network. One subsidiary, with its own organization, now wants Claude to call a staffing-calendar tool. Its developer proposes a shortcut: stop decrypting traffic to every Anthropic hostname.

That control is Tenant Restrictions, which enforces network-level access control, and the shortcut conflicts with what MCP tunnels in Claude Enterprise call for. When you use Tenant Restrictions with a TLS-intercepting forward proxy, do two things:

- Keep `api.anthropic.com` under interception.
- Include the organization that owns the tunnel in the Tenant Restrictions list.

Here the subsidiary's organization owns the tunnel, so it goes on the list. Both steps apply whether the group exempts the tunnel client (`tunnel-client`) from interception or has the forward proxy inspect all connections.